Every row in a property management firm's transcript browser shows the label "kept for 6 years", a constant the developer typed in once. A colleague asks whether that figure holds for every conversation that staff have with Claude.

It does not. In the Compliance API for Claude Enterprise, retention differs by session family and by organization settings:

- **Local sessions** (on users' machines): 6 years is the default. If the organization has set a finite custom conversation retention period, that period applies. In organizations with HIPAA readiness enabled, the period is 30 days.
- **Remote sessions** (in the cloud): no default retention period exists.

Anthropic holds the data in both cases. The label should therefore come from the firm's actual configuration for local sessions, and the six-year figure should be removed from remote session rows altogether.